Claude Science in Claude lets you share a result by sharing a link to it. If you are on a Team or Enterprise plan, you have a second option, which is sharing analyses with teammates. Sharing worked differently in the old Claude Science desktop app, now closed, where you downloaded files and then sent them to people.